Lucía is adding a cache to a coding tool that acts as a Model Context Protocol (MCP) client. One server attaches the number 0 to its list of tools and another attaches 300000. Her draft reads the zero as "keep forever."

That reading is backwards. The number is `ttlMs`, the cache-lifetime hint in `ListToolsResult`, which is what `tools/list` returns in the MCP 2026-07-28 schema. Two cases are defined:

- With `"ttlMs": 0`, the response SHOULD be considered immediately stale, and the client MAY re-fetch every time the result is needed.
- With a positive value, the client SHOULD consider the result fresh for that many milliseconds after receiving the response.

Lucía's cache should therefore mark the first server's list stale at once. The second stays fresh for five minutes, counted from the moment her client received it.